**When does the redirect message take over?**

A new instruction sent behind an interrupt becomes the start of the agent's next turn, once the old turn has closed. For a client watching the Claude Managed Agents (beta) stream, the order goes like this. The agent applies the interrupt first. The stream then carries the `user.interrupt` event, and `session.status_idle` marks the end of the cut-off turn, unless a running workflow run holds the session in `running`. Work on the follow-up `user.message` starts after that.